**My logs say every streamed Claude reply used 1 output token. What am I reading wrong?**

*I take `usage` from the first event and move on.*

You're reading the initial values. In a basic text stream from the Claude Messages API, `message_start` carries a message with empty `content`, `stop_reason: null` and a starting `usage`, such as `{"input_tokens": 25, "output_tokens": 1}`. Next, `content_block_start` opens a text block with `"text": ""`, which the deltas then fill.

The later figures come in `message_delta`, which delivers the `stop_reason` together with `usage.output_tokens`:

```sse
event: message_delta
data: {"type": "message_delta", "delta": {"stop_reason": "end_turn", "stop_sequence":null}, "usage": {"output_tokens": 15}}
```

Log the output count and the stop reason from there. A stream has one or more `message_delta` events, and their token counts are cumulative, so use the latest value and don't add them up.